Per-call approval isn't available in Inference hooks, which only Claude Enterprise organizations can use. If one Claude response asks for a calendar lookup and a record update, the AI security server sees both in one request and answers once, allowing both or denying both. No second endpoint or verification scheme is needed for this request, because Anthropic sends it where the prompt frame goes, signed the same way, with the same headers and top-level fields. The request is called the tool call frame.